**Repeated parsing in a profiler trace**

Gabriel tunes a Java service that summarizes support tickets for a telecom company. Running version 0.9.0 of Anthropic's client, he suspects from a profiler trace that responses get parsed more than once, and he has started storing the parsed object himself.

Anthropic Java SDK 1.1.0, released on 2025-04-03, listed one performance improvement, and it targets this area: the client cached the parsed type in `HttpResponseFor`. Caching means the parsed value is kept for reuse.

Gabriel upgrades to 1.1.0 and profiles again to see whether his own storage is still worth keeping. The same release also added an enum validation method, exposed a request body setter and getter, made datetime deserialization more lenient, and made union deserialization more robust.